A graduate student reruns a moderation notebook several times a day while adjusting samples. He worries that every run pays for turning the same policy text into rules again.

The Python notebook in the Claude Cookbook guide "Content policy enforcement with Claude" avoids that by caching each compiled ruleset as `evaluation/compiled/<name>.json`:

```python
CACHE = pathlib.Path("evaluation/compiled")

def rules_for(name, dom):
    if name == "ad_creatives":
        return golden
    cache = CACHE / f"{name}.json"
    if cache.exists():
        return json.loads(cache.read_text())
    doc, attempts_ = compile_policies(dom["policies"], dom["schema"], dom["context"])
    cache.write_text(json.dumps(doc, indent=2))
    return doc
```

For `product_listings` and `ugc`, the function loads the cached file when it exists, and otherwise compiles the policy with Claude and saves the result. The `ad_creatives` domain is the exception. It returns `golden`, the hand-written ruleset that the notebook uses to keep results reproducible from run to run.